The integration-management skill in Anthropic's corporate-legal plugin says of its formula injection defense, the neutralizing of spreadsheet cells that could run as formulas, "This is not optional." The reason it gives Claude is the harm to the person receiving the file: "A spreadsheet your user opens in Excel that triggers a macro or exfiltrates data via DDE is a supply-chain attack on your user."